**Why the browser panel looks older on a work account**

Priya uses Claude beside her web pages at home on a Max plan, where her panel conversations show up in her history. At the logistics company where she works, on an Enterprise plan, the same panel looks like the previous version.

The difference is in how the side panel of Claude in Chrome, Anthropic's browser extension, runs. On Max, Ultra, and Team plans it runs as a Claude Cowork session. Pro plans get this as the rollout reaches each user. On Enterprise plans, an owner or admin must first enable two things for the organization: Claude in Chrome and Cowork in the cloud. Until that happens, the side panel uses the classic experience.

Priya's next step is to contact her admin and ask for both settings. The Help Center article "Claude in Chrome admin controls" covers the admin side.